When an identity provider lists `offline_access` in `scopes_supported`, Claude Desktop on 3P's browser sign-in to a managed MCP server requests that refresh-token scope on its own. No configuration is needed, so the boolean `oauth.appendOfflineAccess` in `managedMcpServers` is normally left out, and Google entries in particular should leave it unset. An Off value is not a way to suppress `offline_access`; it merely keeps the app from asking Google for a refresh token.